One harness on Claude Sonnet 5.5 shuffles its tool definitions between requests. Another keeps the order fixed but appends "Today is 2026-09-02." to the description of `lookup_order`. Only the second breaks earlier reasoning. The Claude API's preserved-thinking check, which ties `thinking` blocks to the conversation that produced them, compares `tools` as a set keyed by name. Position in the array is ignored, as is a field left at its default, while a rewritten description is a mismatch.